**Tallying validation findings by code can undercount**

A dashboard that counts marketplace problems by stable code sees only the first problem of each skipped plugin. The rest appear as text, because the `error` field joins every message while `error_code` keeps the first problem's code. In reports from marketplace validation in the Plugins API (Claude Enterprise organizations only), codes appear in three places: on each `plugin_errors` entry, on each warning, and, when nothing could be validated at all, in `manifest_error_code`. Show `error` alongside the code so that readers see all the problems found for a plugin.